A backend developer is about to change how a demo app checks for a user's key at startup. She wants to know which existing checks will tell her if a missing key or a half-initialized session starts misbehaving.

In the Browser Use Demo from Anthropic's claude-quickstarts repository, which has a Streamlit interface, the relevant file is `test_streamlit_helpers.py`. According to the test README, it tests `authenticate()` with different providers and key states, which is closest to her change. It tests `setup_state()` with both fresh and partial initialization, and `get_or_create_event_loop()` with various loop states. Beyond those three functions, the file covers environment variable handling when variables are present, missing or invalid, lambda evaluation in state initialization, concurrent access and thread safety, and error recovery scenarios. Any new tests for her authentication change fit alongside these helper tests.